A film festival's submission-sorting tool has a handover note that says only "Claude, on Google Cloud". The new developer wants to know how long the model will stay available, and the note isn't enough to answer that.

Google Cloud offers Claude in two forms, and they follow different retirement rules. Claude Models on Google Cloud (Anthropic managed) is an Anthropic-operated platform, so the dates on Anthropic's model deprecations page apply to it, including any date listed there under that platform's name. Claude Models on Google Cloud (Google managed) is partner-operated. It sets its own retirement schedule, so a model's lifecycle status and dates can differ from the ones Anthropic lists.

The first step is to establish which form the tool uses. For Anthropic managed, the developer reads the model deprecations page. For Google managed, the developer reads that platform's model table.